A log line saying "served by the fallback model" would be wrong if that model ran and then refused as well. With the Claude API's server-side refusal fallbacks (beta `fallbacks` parameter), this can happen, so TypeScript code tests two things before printing the serving model's name: that a fallback ran, and that the final `stop_reason` is not a refusal.

```typescript
const fallbackRan = (response.usage.iterations ?? []).some(
  (entry) => entry.type === "fallback_message",
);
if (fallbackRan && response.stop_reason !== "refusal") {
  console.log(`Answer came from ${response.model}`);
}
```

The first test looks for `fallback_message` in `response.usage.iterations`, and the name comes from `response.model`.